**Q: I've been assuming the minimal and comprehensive project-root templates in claude-md-improver have the same CLAUDE.md sections, and the comprehensive one just has longer entries. True?**

Not true: the comprehensive template has more sections. In the claude-md-improver skill, part of the claude-md-management plugin in Anthropic's claude-plugins-official repository, the Project Root (Minimal) template contains the project name, a one-line description, and three sections: Commands, Architecture and Gotchas.

The Project Root (Comprehensive) template keeps all of that and adds four sections, Key Files, Code Style, Environment and Testing, placed between Architecture and Gotchas. Its full order is Commands, Architecture, Key Files, Code Style, Environment, Testing, Gotchas. Within the sections they share, the one difference is the Architecture placeholder, which is `<structure>` in the minimal template and `<structure with descriptions>` in the comprehensive one.